`IZoomVideoSDKAudioHelper` handles audio connection, muting and device choice in the Zoom Video SDK for Windows. `startAudio()` connects to audio and `stopAudio()` disconnects. `muteAudio(user)` and `unmuteAudio(user)` mute or unmute the user passed in. `getMicList()` and `getSpeakerList()` list the available mics and speakers, and `selectMic(deviceId, name)` and `selectSpeaker(deviceId, name)` pick one of each. The methods are documented in the Windows API reference of the Zoom plugin in Anthropic's knowledge-work-plugins repository.

```cpp
IZoomVideoSDKAudioHelper* audio = sdk->getAudioHelper();
audio->startAudio();
audio->selectMic(deviceId, name);
audio->muteAudio(user);
```